**`system_message_supported: true` carries a lasting risk**

`system_message_supported` determines whether sessions on a model accept `system.message` events. It is set per model in `models.settings`, the catalog changes of a self-hosted Claude Managed Agents server. Before choosing `true`, verify that your inference provider accepts a message with the `system` role on that specific model. A refusal from the provider makes all later turns fail in any session that received the event, and reverting the field to `false` does not repair those sessions.